**Q: I've just been handed our Claude Desktop rollout on a third-party deployment. Where do these managed settings actually go?**

Claude Desktop on 3P (the third-party deployment of the desktop app) reads its managed-configuration keys from three places. You can put a key in an MDM profile, set it in the local configuration file, or have a bootstrap server return it. That rule covers every key except those whose entry carries a label saying otherwise, so check a key's label before choosing how to deliver it. Many keys also have an Admin Console badge, which means the key works with that kind of deployment as well. For instance, `managedMcpServers` has the badge, while `deploymentMode` does not.